Exit code 0 for a superseded work order was the behavior of Claude Code 2.1.321 and 2.1.322, and the November 12, 2026 release, 2.1.323, put it back to 1 for on-demand runners. That release also changed how sessions are handled when they sit at a connector's approval prompt or sign-in within a running tool. On hitting the idle or lifetime limit they are released as paused, and an answer arriving afterward resumes work from a fresh clone. Both changes belong to the self-hosted runner.